An operations analyst is building an inventory of the buckets his company has registered with Anthropic. He wants to record, for each one, the identifier that later requests will accept.

His company uses Claude Platform on AWS. There, AWS External Storage (a bucket in the organization's own cloud account, managed through beta Claude API endpoints) is named by its bucket ARN, in this form:

```
arn:<partition>:s3:::<bucket_name>
```

He doesn't have to assemble the string by hand, because responses return the ARN as the storage's `id`. The organization's External Storage can be listed, newest first, with:

```
GET /v1/organizations/external_storage
```

What he shouldn't record for AWS storage is its `estrg_` ID. Sending that ID on Claude Platform on AWS produces an `invalid_storage_arn` error with HTTP status 400.